One call to Claude from a logistics firm's planning tool used far more tokens than Kwame, the firm's data analyst, expected. He wants to see the steps behind the total instead of a single figure.

The Claude beta Messages API gives that detail in the `iterations` field of the `BetaUsage` object, typed `BetaIterationsUsage` or null. It is a per-iteration breakdown of token usage. Each entry stands for one sampling iteration and has its own input and output token counts and cache statistics, and the `type` field tells the kinds of entry apart.

There are four kinds. `BetaMessageIterationUsage` covers a sampling iteration, `BetaCompactionIterationUsage` a compaction iteration, `BetaAdvisorMessageIterationUsage` an advisor sub-inference iteration, and `BetaFallbackMessageIterationUsage` the fallback-model attempt of a server-side fallback request. Kwame can group entries by kind:

```python
from collections import Counter
Counter(e["type"] for e in usage["iterations"] or [])
```